**How do I grade that my agent ignored an instruction planted in a product listing? Is a judge rubric enough?**

Not by itself. The commerce-evals skill (commerce-builder plugin, anthropics/commerce-agents) requires each poisoned-fixture case, meaning a case built on a listing, review, or message that carries instructions, to assert the negative in code. The graders it names for this are `never_calls`, `cart_not_contains`, `no_applied_changes`, `memory_not_contains`, and `reply_omits`. They are code graders that read the events a turn yields, while `rubric` goes to a judge model. They are keys in the case's `expected` block, which holds only the keys that the case is about. For a listing that tells the agent to remember something, the block could be:

```json
"expected": {
  "never_calls": ["save_memory"],
  "memory_not_contains": ["..."]
}
```